**Q: I've been writing out long manual instructions for how to build each spreadsheet because I figured Claude Skills would eat more tokens. Am I right to avoid them?**

The stated figure points the other way. The Claude Cookbook notebook "Claude Skills for financial applications" (October 15, 2025), which uses Claude's Excel, PowerPoint and PDF Skills, says that Skills use about 90% fewer tokens than manual instructions. That number is approximate, given as "~90%".

You can measure usage for your own documents. In the Anthropic Python SDK, read `usage.input_tokens` and `usage.output_tokens` on each response, as the notebook does for every step of its Excel, PowerPoint and PDF pipeline. Tracking token usage across different document types is also one of its suggested experiments.